An office manager keeps every work login in a password manager. She creates an entry for Claude, then searches the settings for a place to choose the secret phrase that belongs in it.

She won't find one. It is not possible at this time to create a dedicated password for a Claude account. Logging in at claude.ai, in the desktop app or in the mobile apps happens in one of two ways. With "Continue with Google," she enters her Google email address and her Google password, which belongs to the Google account. With "Continue with email," she enters her address and receives a message titled "Secure link to log in to Claude.ai" that carries a login link.